**Listing archived MCP tunnels in the activity feed**

To find out which MCP tunnels were archived, call `GET /v1/compliance/activities` in the Claude Compliance API and narrow the results with the `activity_types[]` query parameter. Every matching activity points to the tunnel concerned by way of the `tunnel_id` field. The type value that marks the archiving of an MCP tunnel is `tunnel_archived`.